Reaching data in a plant's system can be done in several ways, and seven of them are ranked in a fixed order. An MCP server from the vendor comes first, and one from the community or a third party comes second. Third is a scoped custom MCP wrapper around a documented API, and fourth is a read-only database view or replica. A Zapier/iPaaS bridge is fifth, screen-level automation (RPA) sixth, and a scheduled export contract last. This ranking is the access ladder of the custom-connector skill in Claude for Manufacturing, an Anthropic plugin kept in anthropics/claude-plugins-official on GitHub.